**Do I need a second polling loop for canceled Claude batches, separate from the one that watches for normal completion?**

One loop covers both. In the Message Batches API, a canceled batch goes from `processing_status` `canceling` to `ended`, the status a normally finished batch also reaches. This Python SDK loop therefore exits in either case:

```python
import time
import anthropic

client = anthropic.Anthropic()

while True:
    message_batch = client.messages.batches.retrieve("msgbatch_01HkcTjaV5uDC8jWR4ZsDV8d")
    if message_batch.processing_status == "ended":
        break
    time.sleep(60)
```

After it exits, look at the results anyway. A canceled batch might contain partial results for requests that were processed before the cancellation.